The Branch option and the Worktree switch appear at the bottom of the Runs on menu in the Claude Desktop Code tab's centered prompt box layout, the one where a new session shows the prompt box in the middle of the window. They show up there under a specific condition: you selected one folder, and that folder is a local Git repository.